**Q: Our gateway attaches server-side `fallbacks` only during peak hours. Some long message threads now die with a 400. Are the two connected?**

Very likely, if the error code is `thread_fingerprint_mismatch`. On the Claude API, a message thread (beta, header `message-threads-2026-08-12`) needs `fallbacks` on every one of its requests or on none. A thread that starts without the field and gains it when peak hours begin triggers that 400, and so does one that loses the field when they end.

Changing the value of `fallbacks` between requests is allowed; only its presence must stay constant. Decide at the create request and hold that choice for the whole thread, or start a new thread to switch. The error arrives before the model runs, so no tokens are used and the thread is unchanged.